To notice when a restriction or ban opens or ends on one of your Claude Platform user profiles, list the profiles at regular intervals and check `enforcement_status` and `enforcement_actions` against your last reading. A shortcut based on the profile's timestamp can miss changes: either field can change without a matching change to `updated_at`, so that timestamp shouldn't be used for this purpose.